The Credit Metric Threshold Colors table of the 3-statement-model skill, in Anthropic's anthropics/financial-services repository, includes one coverage metric and two liquidity metrics for which higher values are green. Interest Coverage is green above 4.0x, yellow at 2.5x-4.0x and red below 2.5x. Current Ratio is green above 1.5x, yellow at 1.0x-1.5x and red below 1.0x. Quick Ratio is green above 1.0x, yellow at 0.75x-1.0x and red below 0.75x.